**One persistent session per conversation, with visible tool calls**

Users of a research assistant may want to watch what the agent is doing while its answer appears. One sample application for Claude Managed Agents (beta) shows this pattern in a browser: the reply streams in, a live feed lists the tool calls, and each conversation is a single persistent session. It is a research analyst built on Vercel's Chat SDK, published as the Chat SDK quickstart at `managed-agents/chat-sdk` in `anthropics/claude-quickstarts`.